An engineer drafting a design review for a service that calls Claude on the `bedrock-mantle` endpoint has to say how it will prove its identity to AWS. If the aim is the most secure, long-lived access, the answer is the recommended Bedrock service role. If people sign in with federated corporate identities, it is an IAM assumed role. If the software cannot sign requests, the remaining option is a bearer token (an Amazon Bedrock API key), the choice ranked last. Those are all the authentication paths that Claude in Amazon Bedrock supports.